**A template that always builds the nested object gets it wrong**

Imagine verifier code for the Access Transparency transparency log (beta, Compliance API) that always constructs nested objects and fills their keys from the served event. For an event lacking the object, it emits something like `{"email_address":null,"type":null}`, which is not what the log entry, or leaf, holds. The leaf has a lone `null` in that position, whether the Activity Feed omitted the object or served it as `null`. Many access events come without resource information, so such code would often produce the wrong bytes. The two fields under this rule are `actor` and `resource_details`.